A script that repairs its own rejected writes to a Claude organization's IP allowlist (Admin API, beta) needs to know which value caused the 400. If the allowlist is on and the list left out the caller's address (`ip_allowlist_would_lock_out`), the address to cover arrives as `current_ip`. If two entries were the same network (`ip_allowlist_duplicate_range`; keep one) or an added range was too wide (`ip_allowlist_range_too_broad`; split it), the offending value arrives as `ip_range`. Both fields live in `error.details`, beside `error_code`.